A museum's audio-guide backend reaches Claude through Amazon Bedrock and has always started with a warning that nobody read. After the move to the `anthropic` Python SDK 1.x, the container crashes as soon as it builds the client.

`AnthropicBedrock()` and `AsyncAnthropicBedrock()` used to warn and fall back to `us-east-1` when no region was configured. On 1.x they raise `ValueError` at construction. The region is resolved from `aws_region=`, then `AWS_REGION` / `AWS_DEFAULT_REGION`, then the region configured for the boto3 session or `aws_profile`. Supply one rather than guessing, and hardcode the old default only after confirming it was the region really in use:

```python
client = AnthropicBedrock(aws_region="us-east-1")
```

Bedrock streaming changes as well: unknown event types are skipped instead of yielded, and the only known case is the `amazon-bedrock-invocationMetrics` frame. Code that filtered those frames can be deleted, while code that consumed them loses the metrics on 1.x.